# Plan review: two teams copy the course chatbot's layout

Two teams finished the chatbot project in the Claude Academy course "Claude with Google Cloud's Vertex AI" and drafted plans for their own work with the Model Context Protocol (MCP). Both drafts reproduced the layout of the course project, which a reviewer summarized first.

**The layout being copied.** In the course chatbot, the application's own server contains the MCP client. That client exchanges messages both ways with an MCP server, which is a separate component outside the application's server.

**Team A's plan.** Team A runs a service and wants AI models to be able to use its capabilities. The draft listed an MCP server and an MCP client as deliverables.

*Reviewer's comment:* The stated goal is to expose the service to AI models, and a team with that goal might build just an MCP server. Nothing in the goal calls for the client, so it can come off the list.

**Team B's plan.** Team B wants its application to connect to MCP servers that other developers have already built. The draft also included a new MCP server, to match the course project.

*Reviewer's comment:* The servers this team needs already exist. Building just an MCP client covers the goal of connecting to them. In terms of the course layout, the client is the piece that sits inside the application's server, and the separate MCP server on the other end of the connection comes from someone else.

**Outcome.** Team A kept only the MCP server in its plan, and Team B kept only the MCP client.